`default_config` and `configs` are both left out of an MCPToolset when the server being migrated had no `tool_configuration`. That case, in the deprecated `mcp-client-2025-04-04` version of Claude's MCP connector (beta, Messages API), meant that all tools of the remote Model Context Protocol (MCP) server were enabled. The toolset itself is still added to the request:

```json
{
  "tools": [
    {"type": "mcp_toolset", "mcp_server_name": "example-mcp"}
  ]
}
```

With only these two fields, the migrated request exposes every tool on `example-mcp`, as the old one did.